A contractor named Wei is verifying automatic sign-in for a client's published Claude connector. He has to use the listing's live address, but he works from a separate test organization, not the one that owns the listing.

For Enterprise Managed Auth (Claude Team and Enterprise plans), a connector at a listing's URL lacks the **Auto-connect** row until Anthropic marks the listing or enables the feature for the organization. Wei can request the second option. He first adds the custom connector at that URL in an organization that doesn't have the connector from the directory. He then emails `mcp-review@anthropic.com` to have Enterprise Managed Auth enabled for it, including:

- the listing's name
- whether a tenant ID, the product's ID for a customer workspace, is needed
- the **Organization ID** from **Organization settings > Organization and access**